**Where assistant behavior comes from**

An AI assistant reads a typed message as something being asked of it, replies with an answer instead of rambling on, and turns down requests that are harmful. Pretraining, the earlier stage of next-item prediction over vast data, yields a document completer with no concept of helping anyone. According to Claude Academy's lesson "How AI Gets Its Character," these assistant habits are a layer built on top of that completer, and the stage that builds it is fine-tuning.